A cold prompt cache is the price whenever one Claude conversation is routed from model to model, and earlier reasoning goes too if the receiving model cannot read the previous model's thinking blocks. Teams combining two models have to count those costs and validate the result as a full change of architecture. The list of combinations with measured wins over one model is short. It holds the advisor, a frontier model consulted by a cheaper executor, and the orchestrator, a frontier planner delegating to cheaper workers, and nothing else.